**`computer_toolset_20260801`: the GA form of computer use**

`computer_toolset_20260801` is the generally available computer use toolset for Claude, and it needs no beta header. Computer use is GA on the Claude API, Claude Platform on AWS, Amazon Bedrock, Google Cloud Vertex AI and Microsoft Foundry, whereas `computer_20251124` and older versions are beta on all five. Claude Opus 5.6 and Claude Sonnet 5.6 require the toolset and reject the earlier tools, and this applies on Bedrock too.